**Where `CacheControl` is defined in the Claude API C# SDK**

`CacheControl` is the property through which prompt caching is requested, and more than one class defines it. `TextBlockParam` has it, which covers system prompt blocks. `Tool`, the class for a tool definition, has it as `Tool.CacheControl`. The request object has it as well, at its top level, as `MessageCreateParams.CacheControl`. The system block usage looks like this:

```csharp
new TextBlockParam { Text = longSystemPrompt, CacheControl = new CacheControlEphemeral() }
```

| Class | Property |
|---|---|
| `TextBlockParam` | `TextBlockParam.CacheControl` |
| `Tool` | `Tool.CacheControl` |
| `MessageCreateParams` | `MessageCreateParams.CacheControl` |